On Monday morning, a newsroom's developers found that their local MCP servers had stopped loading in Claude Code. Their administrator had approved two web addresses on Friday and assumed that locally launched servers would be left alone.

An `allowedMcpServers` list applies to both kinds of server. His list looked like this:

```json
{
  "allowedMcpServers": [
    { "serverUrl": "https://mcp.example.com/*" },
    { "serverUrl": "https://*.internal.example.com/*" }
  ]
}
```

With only `serverUrl` entries, a stdio (local) server with any command is blocked, because there are no name or command entries for it to match. The reverse also holds: a list with only `serverCommand` entries blocks an HTTP server such as one named `my-api`, since no name entries exist to match. He restores each local server by adding its exact command as a `serverCommand` entry. Servers that skip the allowlist check, such as the built-in `ide` server, are unaffected.